**Canopy build plan: accessibility**

The Canopy build plan, `prompts/canopy/BUILD_PLAN.md` in Anthropic's archived `riv2025-long-horizon-coding-agent-demo` repository, lists six accessibility requirements for the JIRA-like app. Color contrast must meet WCAG AA at minimum (4.5:1 for text). All interactive elements need a visible 2px focus ring, and the full app must be navigable by keyboard. Every control carries an ARIA label for screen readers. Motion respects `prefers-reduced-motion`, and font scaling works up to 200% zoom.